**How can my event handler tell advisor traffic apart from everything else in a Managed Agents session, and do I have to clean those threads up?**

Match on the reserved name `anthropic.advisor`. In Claude Managed Agents (beta; advisors aren't on Amazon Bedrock), every time the agent consults its advisor model, the platform spawns a thread with that name. The thread terminates itself when the consultation completes, so you don't need to stop it. The name appears in two fields. Thread lifecycle events carry it as `agent_name`. The advice reaches the primary thread as an `agent.thread_message_received` event, which carries it as `from_agent_name`. SDK spellings vary: Java and PHP use `agentName` and `fromAgentName`, while C# and Go use `AgentName` and `FromAgentName`.